So that each claim in a combined search answer traces back to where it came from, direct references are attributed inline and a closing "Sources:" list is added for completeness. One entry in such a list, with ~~email as the placeholder for the connected email tool, reads:

```
- ~~email: "API Decision" from Sarah Chen (Jan 15) — formal confirmation
```

The rule that every claim must be attributable, along with both formats, comes from the knowledge-synthesis skill of Anthropic's enterprise-search plugin.